**Design note: where a support assistant's traffic can be prioritized**

*Context.* Our support product has two halves. A chat endpoint calls the Messages API on the Claude API, and a proposed background worker would run on Managed Agents. We asked whether both could run on Priority Tier, the service tier in which the API serves requests ahead of all others to help minimize "server overloaded" errors at peak times.

*Finding 1: the API surface decides first.* Managed Agents has no service tiers at all, so Priority Tier cannot apply to the worker. On the Claude API, the Messages API is the route to them.

*Finding 2: the model has to be on a short list.* For the Messages API, support covers five model entries in the Fable and Opus lines (Claude Fable 5, plus Claude Opus 4.5, 4.6, 4.7 and 4.8), along with Claude Sonnet 4.6 and Claude Haiku 4.5. The chat endpoint uses `claude-haiku-4-5-20251001`, which qualifies.

*Finding 3: a qualifying model is not enough.* The organization must also hold a capacity commitment. We never bought one, and Anthropic no longer offers them for purchase. Service tiers are marked legacy, and only organizations with an existing commitment keep Priority Tier, through their contract end date.

*Consequence for reliability planning.* The 99.5 percent uptime target, backed by prioritized computational resources, belongs to Priority Tier. Our chat requests run on the standard tier, which is the default for all API requests and has best-effort availability, so we leave that number out of our planning.

*Decision.* Build the chat endpoint for the standard tier and choose Managed Agents for the worker without regard to tiers. If guaranteed capacity becomes a requirement, contact Anthropic sales at https://claude.com/contact-sales.